A reply from Claude Sonnet 5.5 that ends abruptly may have run out of room because the model's thinking used part of the token limit. That thinking is counted whether or not it appears in the response. The limit needs space for thinking plus the expected reply. In agentic coding, the recommended setup is a streamed response with 128,000, the most this model allows, as the value of `max_tokens`:

```json
{"max_tokens": 128000}
```